**A breakpoint left behind keeps a lasting instruction uncached**

When an explicit `cache_control` breakpoint stays where it was before an instruction was appended, the instruction sits outside the cached prefix on later Claude API requests. Moving the breakpoint to a block after it, from the following turn onward, brings it in, and top-level automatic caching can make that move instead. The instruction is then served from cache in the same way as user and assistant turns.

This holds for ordinary mid-conversation system messages (`role: "system"` in `messages`). It does not hold for turn-scoped ones, the beta kind marked `clear_at: "next_user_message"`.